Storing events durably, writing them in, and reading them out are three jobs that must be covered before an always-on agent can be triggered through a queue of events. Storage falls to a durable list, typically a database table. Writing is done by a handler, most often an HTTP endpoint, and reading by a worker, commonly a background service. Together these three parts form the simplest version of what Anthropic's November 13, 2026 guide "Building always-on agents" calls the event inbox.